**Q: Sales is onboarding new customers all month. Is it safe to tweak our live Linked billing app's homepage URL in the middle of that?**

Hold off if you can. With Linked billing, part of the Claude Platform OAuth beta, customers link their organizations to your app so that you can bill requests to them. Once the app is live, changing its homepage, name, logo, or redirect URIs restricts new connections to test users until Anthropic approves the edit. Your new customers couldn't link on their own during that window. A rejection doesn't lift the restriction either: it stays in place. The one exception is invoiced billing. If Anthropic invoices your organization for its API usage, no change starts a review.